**Q: Why won't the output of Anthropic's fraud-detection skill just say "fraud"?**

A pattern match doesn't establish intent, and the skill's wording reflects that. The fraud-detection skill in the anthropics/healthcare repository, which screens Medicare/Medicaid claims, frames what it finds as "indicators consistent with [scheme]" instead of calling it "fraud". Whether intent existed is left as a downstream investigative or legal determination. The skill describes this phrasing as standard language for an SIU, the investigative team that receives the referrals, and its renderers, the scripts that turn results into reviewable output, use the same framing.